The owner of a two-person automation shop lets an agent generate helper scripts. His prompt asks for them to go in one folder, and he still runs a cleanup job each evening to look for strays. He would prefer a rule in code that acts before a file is written.

Hooks in the Claude Agent SDK do that. A hook lets a developer intercept and control tool usage, and it can modify a tool call before execution. The SDK's TypeScript Hello World example, in `anthropics/claude-agent-sdk-demos`, contains nearly his case: a `PreToolUse` hook enforces that `.js` and `.ts` files can only be written to the `custom_scripts` directory. The hook's matcher is `"Write|Edit|MultiEdit"`, naming three file tools. The hook function returns `{ continue: true }` to allow a call, or `{ decision: 'block', stopReason: '...', continue: false }` to deny it. He creates the folder first with `mkdir -p agent/custom_scripts`.